**The 90-second wait for Claude's reply**

Because the Claude Code dispatch command exits before Claude answers, a CI test of a self-hosted environment has to poll for the reply. The example script allows 90 seconds per turn, a figure you should adjust to match how long your environment takes to cold-start. Each second it runs `grep -qF` for the expected phrase against `$E2E_REPLY_DIR/<session_id>.txt`, the file produced by the Stop hook on the runner. This loop lives in a function named `await_reply`:

```bash
await_reply "$SESSION_ID" "$EXPECT1"
```

Self-hosted environments are a public beta on Team and Enterprise plans.